For a one-shot question to Claude Code, the prompt has to arrive by one of two routes: as an argument, as in `claude -p "your question"`, or through a pipe, as in `echo "your question" | claude -p`. Leaving out both while still passing `-p` or `--print` gives the run nothing to send. In any environment, the result is `Error: Input must be provided either through stdin or as a prompt argument when using --print`.